# Code review: an `env` block in Claude Code user settings

A developer asked for comments on this `~/.claude/settings.json`, adding that an API credential would go into `env` next:

```json
{
  "bashOutputMaxChars": 200000,
  "env": {
    "DISABLE_AUTO_COMPACT": "1",
    "ANTHROPIC_BASE_URL": "https://proxy.example.com",
    "NO_COLOR": "1",
    "BASH_MAX_OUTPUT_LENGTH": "50000"
  }
}
```

**Shape: correct.** `env` maps variable names to string values, and Claude Code applies them to every session and to the subprocesses it starts. The key fits any settings file and takes most documented Claude Code variables. If this block is later moved into project or local settings to share it, remember that those files can't set some variables.

**First two variables: keep.** `DISABLE_AUTO_COMPACT` set to `"1"` stops automatic compaction, and `ANTHROPIC_BASE_URL` sends API requests through the proxy.

**`NO_COLOR`: depends on the goal.** Placed in `env`, it reaches subprocesses only, and the same holds for `FORCE_COLOR`. If the goal is to change the colors of Claude Code's own interface, set the variable in the shell before running `claude`.

**Output limit: fix two things.** `bashOutputMaxChars` (v2.1.261 or later) controls how much of a successful command's output Claude receives inline, 30,000 characters when unset. It takes a positive integer clamped to `4000` through `128000`, so `200000` acts as `128000`. Setting it also makes Claude Code ignore `BASH_MAX_OUTPUT_LENGTH`, so that line can be deleted.

**Planned credential: rejected.** Anything in `env` sits in the file as plain text and is passed to every subprocess Claude Code launches. API credentials belong with the `apiKeyHelper` setting. A rotating OTLP bearer token belongs with `otelHeadersHelper`.